"Before you start optimizing" is step one of the Claude Cookbook checklist for Claude API costs. It has three parts: get the use case working on a capable model, build an eval, and measure a baseline. The Cookbook's cost optimization notebook picks Opus (`claude-opus-5`) as its default model. A different use case might warrant a different intelligence ceiling, and the baseline eval helps identify the right model to start from.

```python
OPUS = "claude-opus-5"
MODEL = OPUS
```